Transcripts from a home workout coach show remarks such as "Earlier I called this a dumbbell row, but bent-over row is more precise." Nothing in the plan changed, yet the aside distracts people in the middle of a session.

Claude Opus 5 narrates corrections to its earlier statements more than prior models do, which can be unwelcome in a user-facing product. A prompt can restrict the habit to corrections that matter:

```text
Only correct an earlier statement when the error would change the user's code, conclusions, or decisions. State corrections plainly and briefly, then continue the task. For slips that change nothing for the user, make the fix and move on without noting it.
```

By this rule, a wrong number of sets still calls for a short, plain correction, since it alters what the user does. A harmless wording slip is simply fixed.